A developer is drawing a data-flow diagram for a restaurant-review summarizer. Each call sends review text to Claude together with a description of the JSON fields wanted back. One box on the diagram is still empty: which of these pieces are kept after the call, and for how long.

Sending a JSON schema that Claude's response must follow is the structured outputs feature. Its eligibility for zero data retention (ZDR) is "qualified". Under those terms, prompts and Claude's outputs are not stored. The JSON schema is the only item that is cached, and it is held for up to 24 hours since last use. Restrictions apply to Covered Models.

On the diagram, under these ZDR terms, the review text and the summaries are marked as not stored, the schema is marked as cached for up to 24 hours after it was last used, and a note records the Covered Models restriction.